**Deciding when an attached file can go**

The fact that a file was already sent on an earlier turn is no sign that it can be removed. If the conversation is still running on the Claude Messages API with the `thread` field, each file that it uses needs to stay available. The reason lies in how message threads (beta, header `message-threads-2026-08-12`) store a conversation: files are held by reference, so the stored history relies on the original file and can't stand in for it.